**Limiting the reach of a command nobody reviewed**

Once an application adds the bash tool (`bash_20250124`) to a Claude API request, any shell command named in Claude's `tool_use` block gets run by that application. To confine what such a command can touch, put the shell session inside a container, a virtual machine or a similar isolated environment, and start it from an account holding no more privileges than the job needs. That account is called the least-privileged user, and the stance behind the setup is to treat each command as untrusted input.